Two weeks is the time a company has to separate traffic with workspaces when only its own team uses Claude (**Internal use**). A product used by outsiders (**Customer use**) gets no such window: traffic has to be separated with user profiles before customers are served. A company may be asked to confirm these points in the Verification Portal ahead of accepting the terms, as program requirements of Enterprise Frontier Safeguards (beta) on Claude Platform.